**Q: Is there a way to rerun only Code Review, or only our own change-risk classifier, in Claude Approvals?**

Yes. Add the classifier's name to the rerun command, in the form `@claude approvals rerun <classifier>`, alone on the first line of a new comment. It applies to Code Review or a custom classifier that your policy uses.

For Code Review:

```
@claude approvals rerun claude/code_review
```

For a custom classifier:

```
@claude approvals rerun repo/change_risk
```

You need write access, the pull request can't be a draft, and Approvals has to be outside observe mode. On a fork's pull request, someone with write access must first vouch for the latest commit. Every run is billed.